The Android Join/Start Pattern in the Zoom plugin's Meeting SDK skill lists as its first guardrail: "Do not hardcode secret in app." In the same document's attendee join flow, it is the backend that creates the short-lived SDK signature/JWT (JSON Web Token) for the Android app. The Zoom plugin is a partner-built Claude plugin in Anthropic's knowledge-work-plugins repository.